**Where do I start looking when approval succeeds but nothing connects?**

*Hi, first week owning our Claude Enterprise setup. I logged in through our identity provider, clicked approve, and the connector for our MCP server (the one behind the tunnel) doesn't say connected. I have no idea which part broke.*

Go to the sign-in troubleshooting entries for Claude Enterprise MCP tunnels and find the one that matches your symptom. A working setup shows the connector as connected in claude.ai after sign-in and approval, so those entries are the next stop when it doesn't.

Look up the symptom before changing the connector. Values entered under **Tunnel OAuth configuration** can't be edited later; correcting one means removing the connector and adding it again, and every member then has to connect again.